**Claude stopped clicking anything in Chrome halfway through a task. What do I try first?**

Check the page for a JavaScript dialog. In Claude Code's Chrome integration, an alert, confirm or prompt box can block the page, so dismiss it by hand in Chrome and then tell Claude to continue.

With no dialog in the way, or if the browser commands still fail, ask Claude to open a new tab and retry the task. The third step is restarting the Claude in Chrome extension, the browser add-on that Claude Code connects to. Open this address in Chrome:

```text
chrome://extensions
```

Disable Claude in Chrome there, then enable it again.